Autoregressive language models, a category that includes the model underlying Claude, are pretrained on one objective: predict the next word from the preceding text in a document. Pretraining is the initial training on a large unlabeled text corpus. A model that has had only this training has no inherent strength at answering questions or following instructions. Drawing a particular behavior out of it often requires deep skill in prompt engineering, and fine-tuning and RLHF (reinforcement learning from human feedback) are used to refine such models.